A family law clinic student is preparing a filing and assumes the draft already fits the local court, since the professor entered the clinic's state during setup. The `/ramp` onboarding skill, part of the legal-clinic plugin in Anthropic's claude-for-legal repository, warns against relying on that. One of the verification habits it teaches is to check jurisdiction-specific details. The plugin does know the clinic's state from setup, but local court quirks change. Knowing the state is not the same as knowing what a particular court requires today, so the student should double-check the draft against the current local rules before it goes anywhere.